**Q: Whenever I ask an AI about my lab work, the advice could apply to anybody. Is that just how these tools are?**

A: The likely cause is missing context. Claude Academy's course AI Fluency for Scientists (beta) explains that AIs tend to give generic answers unless they have context about your work. Its section "Give AI the context and goals it needs" covers what an AI needs to know to be helpful and how to make that context persist between sessions. By the end of that section you have an AI that already knows your research, your methods and your goals, along with five experiments to try with it.